**Membership in many IdP groups breaks requests after sign-in**

A developer who is a member of a large number of identity provider (IdP) groups can sign in to a Claude apps gateway and then find that requests fail. The gateway enforces a cap on the combined size of a request's headers. That cap is 256 KiB, unless the operator configured `limits.max_request_header_bytes`, in which case the configured value applies. On a gateway older than v2.1.284, the cap is 16 KiB. Requests over the cap are answered with status `431`.